**Research preview MCP tunnels in claude.ai**

A research preview tunnel is an existing MCP tunnel in claude.ai that has its own upgrade guidance, titled "Upgrading from research preview". Its page identifies it in one of three ways: it shows a **Beta** badge, it shows **Beta token**, or it has no **Connect tokens** section. Read the upgrade guidance first if you have such a tunnel and plan to run it on several clusters or hosts in Claude Enterprise.